# Questions and answers: body, media and organization errors when counting tokens

These answers concern the Claude API's beta `POST /v1/messages/count_tokens` endpoint, which counts a Message's tokens, including tools, images and documents, without creating it.

**Where does the endpoint say what went wrong?**
In the response body, at `error.details.error_code`. Every code named below is a value of that field. The endpoint can return the Claude API's general HTTP errors as well.

**Which codes concern the request body?**
There are four. `request_body_encoding_invalid`, `request_body_encoding_unsupported` and `request_json_values_limit_exceeded` are returned with HTTP status 400. `request_body_too_large_after_decoding` is returned with 413.

**Which codes concern documents and media?**
`document_text_limit_exceeded` and `media_processing_failed` both have status 400.

**My request failed with `organization_media_urls_disabled`. Is that a 400 too?**
No, it comes with status 403. The similarly named `organization_url_fetch_disabled` is a 400, so compare the full code and not just its opening word.

**What other organization-related codes have status 400?**
Two more do: `organization_on_hold` and `claude_code_key_creator_not_member`.

**Can counting tokens return a 429?**
Yes. The endpoint's own code for that status is `enforced_spend_limit_reached`.

**Is the status enough to tell a body problem from an organization problem?**
It is not enough for a 400, since `request_body_encoding_invalid`, `media_processing_failed` and `organization_on_hold` all share that status. Read `error.details.error_code` to tell them apart. Statuses 413 and 429 each have just one endpoint-specific code.